`UNABLE_TO_GET_ISSUER_CERT_LOCALLY` is a certificate error that requests in Claude Desktop sessions can fail with after v4.16336.0 (2026-11-03), a release that bundled Claude Code 2.1.317. That version changed sessions to ignore cross-certificates between old and renewed private root certificate authorities (CAs) in the certificate store. The error can appear when the issuing CA of a proxy or gateway names one of them by serial number in its Authority Key Identifier. Adding that issuing CA to the certificate store is the fix.